Close similarity between two Claude API prompts does not produce a cache hit. If any text or image differs anywhere from the start of the prompt through the block that carries the cache marker, the segments are no longer 100 percent identical and the stored prefix does not match. Developers who set explicit breakpoints on content blocks should also confirm that each `cache_control` marker has stayed where it was in the earlier call. Claude's prompt caching calls this requirement exact matching.